Kwame times delegated tasks in Claude Code with a stopwatch app, hoping to learn which ones drag and how busy they were.

A `PostToolUse` hook, a handler that runs after a tool call, replaces the stopwatch. When a foreground call to `Agent` (the tool that spawns a subagent) completes, the hook's `tool_response` holds the result and run telemetry:

- `status` is `"completed"`, and `agentId` identifies the run.
- `content` holds the final text blocks, or a short hand-back note when the report went through the `SubagentHandback` tool.
- `resolvedModel` is the starting model; `modelsUsed` appears only after a mid-run model swap.
- `totalTokens` and `usage` cover the final API request only.
- `totalDurationMs` is the wall-clock duration.
- `totalToolUseCount` counts tool calls, excluding `SubagentHandback`.

Kwame logs `totalDurationMs` and `totalToolUseCount` against each `agentId`.